A procurement lead is weighing a multi-year commitment to a security vendor. AI models keep improving, and she worries about buying something fixed to today's technology that will look dated before the contract ends. She asks whether the product gets better when the underlying models do.

For Kai, Anthropic's customer case study answers this at the level of design: the architecture of Kai's autonomous defense platform is built so that as frontier models advance, its capabilities advance with them. The platform puts a harness, a layer of deterministic algorithms, in front of the model to ingest, cleanse, deduplicate, validate and chunk raw security data. Claude then analyzes inconsistent findings and extracts insights from unstructured data, with Kai routing each task to whichever Claude Sonnet or Opus model suits it best. The claim describes how the architecture is designed.